Confirming that a new setup works, and getting a feel for delegating to Claude, takes one small task built on real material. Toy files fall short because the usefulness of Claude Cowork depends on its context. A suitable trial uses an actual project folder (or a copy of its contents, for anyone not ready to use the live folder) plus one connected app. Claude is asked to write a brief covering the folder's contents and the relationships between its documents, and the user compares it with what they already know, noting what Claude caught, missed or got wrong.